**Log count of running `post-session` hooks**

The `post-session` hook count is a log entry from a Claude Code self-hosted runner that reports how many of these lifecycle hooks are still running. The runner writes it when the drain, its graceful shutdown, starts, and writes it again on a forced exit. Operators can read the number to tell a quiet drain from one that is in the middle of a snapshot. Self-hosted environments, which run Claude Code cloud sessions on runners inside your network, are in public beta on Team and Enterprise plans.